Both the fields and the written comment are stored, and for the usual length of time: until someone clears the attestation or Anthropic deletes them along with the organization. That is the treatment a Security posture attestation in claude.ai, a record of standing on a security control, receives under zero data retention (ZDR) for Claude Code. Customer-managed encryption keys (CMEK) and HIPAA-ready Enterprise plans likewise do not reduce how long the fields or a saved comment are held.